The live streaming scopes in Zoom's granular OAuth scheme, as listed by the Zoom plugin for Claude, are these four:

```
meeting:update:livestream           update a livestream
meeting:update:livestream_status    update livestream status
meeting:read:livestream             get livestream details
meeting:read:live_streaming_token   get a meeting's join token for live streaming
```

The first three each have `:admin` and `:master` variants in the plugin's scopes reference. For `meeting:read:live_streaming_token`, the reference gives an `:admin` variant and no `:master` one.